Five developers on a mobile team each ask Claude Code to lint, test, and draft a commit message, and each uses slightly different wording copied from a chat thread. A skill replaces that copying. In Claude Code, a working prompt saved as a skill can be run by anyone on the team as a `/command`, a short name typed with a leading slash.

Claude Code can create the skill when asked. One developer sends:

```text
create a /precommit skill for this project that runs the linter and tests, then drafts a commit message
```

After that, teammates run `/precommit` instead of hunting for the original prompt. The command name and the steps are example details, so the team can replace them with whatever recurring task has already proved itself on their project.